Volunteer referees in an amateur football league type match reports as free text, and the league's website needs each one as JSON with teams, score and scorers. The home-made trick is to begin the model's reply with `{` in a final `assistant` message, known as a prefill. On Claude Sonnet 5.6 (`claude-sonnet-5-6`), the Claude API answers that request with a 400 error, since only Claude 4.5 and earlier models accept a prefill.

Structured outputs are the fit, because they make the response follow a schema. The developer removes the `assistant` message so that `messages` ends with the `user` message holding the report, then sets `output_config.format` for the match-record schema.

Keeping the `{` as a backup doesn't work on older models either. Claude 4.5 and earlier models return a 400 error when a request carries both a prefill and `output_config.format`.